`client.beta.organization.invites.list()` in the Anthropic Python SDK (`anthropic>=1.1.0`) returns every invite in a Claude Console organization through the Admin API, each with its `status`, `email`, `role` and `invited_at`.

```python
for inv in client.beta.organization.invites.list(limit=100):
    print(f"{inv.email:<45} {inv.role:<16} {inv.status:<9} sent {inv.invited_at:%Y-%m-%d}")
```

Its counterpart `client.beta.organization.invites.delete()` revokes an invite that is still pending. Invites also run out by themselves: each one expires after 21 days.